**From a matching event to an applied result**

An agent event occurs, the Claude Agent SDK finds that it matches something you registered, calls your function, and applies the value your function hands back. That sequence describes a hook at work. Setting one up takes three steps: pick the event that should trigger it, optionally narrow it with a matcher pattern, and write the callback function that contains your logic.